Claude can no longer reach an advertising agency's campaign-reporting server. The team audits its Claude Enterprise MCP tunnel and finds no unfamiliar certificate or token, but the agency's own certificate authority (CA) shows up as revoked. A connect token for the tunnel also leaked recently.

The tunnel check has the Owner follow the first case that applies. An unknown certificate or token comes first and leads to the compromise response. Since nothing is unknown here, the second case applies: your CA was revoked, and calls fail until the CA is replaced.

The order of repairs matters. Because a connect token leaked, the Owner first has new connect tokens deployed. After that, the Owner asks the engineer who runs the stack to follow the steps titled "If the CA was revoked." Without a leaked connect token, the Owner goes straight to that request.